The Enrichley plugin for Claude, which finds, enriches and validates B2B leads, has one account requirement: the user needs an Enrichley account, and that account must have an active subscription. Signing in is done through OAuth. According to Enrichley's marketplace listing, this sign-in method keeps the user's API key private.